Lucía analyzes data in Python and knows no JavaScript. She wants Claude Code to run three checks on her repository at once, feed one result into a follow-up command, and skip the pages of output that don't matter. A colleague mentioned an option based on JavaScript, and she assumed it wasn't for her.

That option is Code Mode, an experimental Claude Code feature that is off by default, and Lucía writes no code to use it. She still describes the task in a prompt, and Claude (Opus 5.5, Sonnet 5.5, Haiku 5.5, Fable 5.2, or a later model) writes the JavaScript that carries it out. A single piece of that code can run commands in parallel, use one result in the next call, and return just the part of the output that Claude needs to read. She starts it on Linux with `CLAUDE_CODE_EXPERIMENTAL_CODE_MODE=1 claude`.